**Parsing the reply twice to keep an unlisted value**

Worried that the library would throw away anything it doesn't recognize, the developer of a plant-nursery stock assistant reads the raw HTTP reply and parses it himself to reach one value missing from the type definitions.

He can drop that code. The Anthropic TypeScript SDK neither validates nor strips extra properties in a Claude API response, so an undocumented property that the API sends remains on the parsed object. What's left is a compile-time complaint, with two remedies: a `// @ts-expect-error` comment, or a cast to the required type. Below, `baz` is a made-up property name.

```typescript
const message = await client.messages.create({
  max_tokens: 1024,
  messages: [{ role: "user", content: "Which shrubs suit shade?" }],
  model: "claude-opus-5-6"
});

// @ts-expect-error baz is not in the types
console.log(message.baz);

const extended = message as Anthropic.Message & { baz?: string };
console.log(extended.baz);
```

A cast is only the developer's claim; the SDK doesn't check the property against it.